Lena maintains an Android app for a language school, and her embedded Zoom meetings fail before anyone appears on screen. She has traced the trouble to the signed token her backend produces, and she suspects it is built wrong.

The zoom-meeting-sdk-android skill, in the partner-built Zoom plugin in anthropics/knowledge-work-plugins, has a routing note for this case. For signature or JWT (JSON Web Token) mistakes, it tells Claude to chain with two other resources, meaning to use them together with the Android skill. One is the Zoom plugin's OAuth skill. The other is the Meeting SDK signature playbook, `signature-playbook.md`. The note gives both as paths relative to the Android skill:

```
../../oauth/SKILL.md
../references/signature-playbook.md
```

So Lena's token problem draws on three documents in the plugin: the Android skill, the OAuth skill and the signature playbook.